`has_more` is a boolean field in the response of the Claude API's List Workspace Members endpoint, one of the beta organization endpoints. It tells the caller whether further results exist in the page direction that was requested. The endpoint offers two cursor parameters, `after_id` for the page after an object and `before_id` for the page before one, and the flag refers to the direction in use.

```json
"has_more": true
```